Revoking an organization's key on Claude Enterprise leaves older search index content unlocked. Anything indexed before the key took effect is held under Anthropic's key until that content is updated or deleted. Existing data written ahead of that moment is also encrypted with Anthropic's key instead of the customer's. This boundary in time, which arrives up to a day after the key is added, is part of how customer-managed encryption keys (CMEK) work.